**Can I limit which folders people choose for projects?**

*New admin here. In Claude Desktop our members seem able to point Claude at any folder on their machine as a project. Did someone misconfigure Claude for Government, or is that normal?*

That's the normal starting state. The setting that governs it is **Allowed workspace folders**, which decides which folders members can pick as a project folder in Claude Desktop. Its default is **Any folder**, so nothing is restricted until you change it.

To narrow the choice, list the folders you want to permit under Sessions and access on the **Config** page; subfolders of a listed folder are included. Note that this setting doesn't stop shell commands that Claude runs in a Code session from reading files elsewhere on the device.